**Newbie here. claude.ai wouldn't let me set up #design in the admin settings, yet #design was listed by the Claude Tag API an hour later. How?**

Both things fit the rules of read-only mode in the Claude Tag API, a beta for Claude Enterprise organizations. Setting a channel up by hand in claude.ai's administrative settings is refused while the mode is on. Three allowed actions can still set the channel up as a side effect, which puts it in the API's list of channels:

- Someone uses Claude in the channel for the first time.
- Someone saves an allowed setting on the channel.
- Someone adds Claude to the channel in Slack, unless Claude is off there.

Check whether a colleague did one of those in #design.